Before approving spend on speed-ups, the owner of a small insurance-claims summarizer on the Claude API asks two things: what will the testing cost, and has anyone checked the eval it will be scored on? The developer was about to set up separate experiments for each question.

In a measured latency search (many latency changes weighed against each other on an eval), one step supplies material for both. The baseline run, in which the current setup runs twice side by side over the same tasks with no candidate, measures noise first of all. It also feeds the plan's prices: the baseline is priced afterwards from its measured cost per request. And it feeds the eval check, which comes before every search, so the developer completes that check before comparing any candidates on the claims eval.